Right beside the client ID is where a developer at a car-wash franchise expected to type his Slack app's secret. He is storing a Slack login in Go for the agent that messages site managers, and the secret turns out to live two levels deeper.

For an MCP OAuth credential in a Claude Managed Agents vault (a store of credentials for MCP servers), the client secret for the token endpoint is nested under `Refresh.TokenEndpointAuth`. That field is a union, `anthropic.BetaManagedAgentsMCPOAuthRefreshParamsTokenEndpointAuthUnion`, and its `OfClientSecretPost` variant takes a pointer to a struct holding `ClientSecret`.

```go
refresh := anthropic.BetaManagedAgentsMCPOAuthRefreshParams{
    TokenEndpoint: "https://slack.com/api/oauth.v2.access",
    ClientID:      "1234567890.0987654321",
    RefreshToken:  "xoxe-1-...",
    TokenEndpointAuth: anthropic.BetaManagedAgentsMCPOAuthRefreshParamsTokenEndpointAuthUnion{
        OfClientSecretPost: &anthropic.BetaManagedAgentsTokenEndpointAuthPostParam{
            ClientSecret: "abc123...",
        },
    },
}
```

In the Go SDK this `refresh` value becomes the `Refresh` field of `anthropic.BetaManagedAgentsMCPOAuthCreateParams`, sent with `client.Beta.Vaults.Credentials.New`.